A volunteer maintaining a food-bank inventory assistant on Claude Haiku 5.5 assumes that a command called a self-test runs offline, and considers adding it to every commit hook.

It makes real calls. The `--self-test` flag of `drop_block_probe.py` confirms that preserved thinking, the check that invalidates a `thinking` block when earlier conversation is edited, is active for the target model. To do so it sends three short requests to `/v1/messages`: one that mints a thinking block, one that replays it unedited, and one that replays it with the first user message changed. All three exercise the model and are billed at that model's normal rates.

```text
python3 shared/preserved-thinking-migration/drop_block_probe.py --self-test --model <the target model id> --yes
```

As with every run that exercises the model, the cost should be stated and approved by whoever pays before the command is run. It should use a test key and never touch production traffic.